**Why `ontoolinput` and `ontoolresult` handlers never fire in an MCP App**

Assigning `app.ontoolinput` or `app.ontoolresult` isn't enough to make those event handlers run. They stay idle while the MCP App (the app that Claude Desktop loads for a Model Context Protocol tool call) has no connection to Claude Desktop. The correct order is to set up the handlers first and open the connection afterward. React apps get that connection from the `useApp()` hook, and vanilla JS apps get it from this call:

```javascript
await app.connect();
```